Tomás runs a tool that helps event planners arrange seating. His Model Context Protocol (MCP) server answers in text, so he pastes a link that sends planners to a separate web page whenever they need to click on something. They keep losing their place in the chat.

The MCP Apps extension fits his need. It is an official MCP extension that provides interactive HTML interfaces rendered inline in the conversation, so the clickable view can appear where the planner is already working. Its identifier is `io.modelcontextprotocol/ui`. Like every MCP extension it is opt-in: his server and the planner's client must both declare support in the `extensions` field of their capabilities. He reviews the specification in the `ext-apps` repository and uses the community-maintained MCP Extension Support Matrix to see which clients support MCP Apps.